A user of Claude Desktop on 3P who wants to sign in to Microsoft 365 through the local connector has to wait for the organization to deploy the connector's managed configuration, which is the only thing that activates it. After deployment, the user looks for the connector in the **From your organization** group and selects **Add**, which starts sign-in. That group is on the **Plugins** page of Claude Desktop.